Plan files and environment variables are two routes by which a Claude API credential can leak out of a Terraform run that uses the Anthropic Terraform provider. Anything written in the provider block also ends up in plan files, so a key or token should never be written there. The environment is readable by provisioners, external data sources, and other providers in the same configuration, so a long-lived organization admin credential should not be kept on a shared runner.